Insight blocks are distinctly formatted, brief explanations that appear during a Claude Code session and cover three topics: patterns in the codebase, design decisions and approaches to implementation. Their purpose is educational. The plugin that provides them is Learning Output Style, an interactive learning mode listed in the claude.com plugin marketplace.